**Q: To see how much each person has spent against their cap, I just call the Claude API's regular list of spend limits, don't I?**

Not quite. `GET /v1/organizations/spend_limits` lists the organization's spend limits, but the per-member view you want comes from a different endpoint, List Effective Spend Limits:

```
GET /v1/organizations/spend_limits/effective
```

For each member of the organization, this endpoint lists two things: the member's effective spend limit and their period-to-date spend, meaning what they have spent so far in the period. With both values returned for every member, you can compare a person's spending against their effective limit. It is part of the Claude API beta reference.